**Background work reaches the proxy on some days only**

Diego exports his proxy address in one terminal tab at work. On Tuesday, the tasks he sent to the background in Claude Code connected fine. On Wednesday, the same steps failed, and nothing warned him.

The cause is the supervisor, the per-user process that hosts Claude Code background agents (`claude agents`, `--bg`, and `/background` sessions). It is one process shared by every terminal, and it inherits the environment of whichever shell starts it first.

A proxy, CA path, or mTLS variable exported only in a shell reaches background agents when that shell happened to cold-start the supervisor. When a different shell started it, the variable silently doesn't arrive.

Diego moves the variable into the `env` block of `~/.claude/settings.json`. Managed settings also work. Settings are the only configuration that reaches every background session on every machine.